`project_id` and `project_name` identify the project in every row of the `data` array returned by Get Chat Project Usage, the beta Claude API endpoint `GET /v1/organizations/analytics/apps/chat/projects`. Both fields are strings. `project_id` is a tagged identifier, meaning an ID with a type prefix, such as `claude_proj_...`. `project_name` is the name of the project. Calling the endpoint takes an organization on a Claude Enterprise plan and an API key with the `read:analytics` scope.